A tax-questions chatbot discards its oldest turns when chats grow long, and its developer must choose a replacement before filing season. Dropping turns changes the history that the Claude API's prefix check verifies for each replayed `thinking` block.

There are three choices:

- Use server-side compaction or context editing.
- Use simple compaction: send a summary plus the new turn, and nothing older.
- Keep the window and give up the retained turns' thinking, either by stripping it as a deterministic, recorded strip or by sending `drop_block`, the `prefix_mismatch_behavior` mode that drops blocks failing the check.

Stripping and `drop_block` are equivalent in effect, and their impact should be measured. A client-side form that keeps the thinking exists only under the `compact-2026-09-04` beta, through on-demand compaction, where old turns are summarized rather than only dropped.